**Design Note: An Evening Meeting-Prep Routine in Claude in Chrome**

*Goal.* Begin each morning with meeting prep finished. Claude in Chrome, the extension that lets Claude work in web pages, achieves this when a calendar-prep prompt is scheduled to run every evening against Google Calendar and Gmail.

*Core prompt.* The prompt gives Claude four jobs per meeting. First, Claude labels the meeting internal or external by examining the attendees' email domains. Second, it looks for recent email threads with those attendees on the meeting's topic. Third, it flags an in-person meeting with no room, or a remote meeting with no video link, and assigns what is missing. Fourth, for external meetings, it notes material to review beforehand, such as docs attached to the meeting or related emails.

*Deeper prep.* The core prompt yields a quick summary of the whole day. An important call can get a follow-up request, in which Claude summarizes recent correspondence with that meeting's contacts to surface what has been discussed and what might come up.

*On-demand version.* After a successful run, the user asks Claude to store the workflow as a skill:

```
Can you save this as a skill? Call it "prep-tomorrow" and have it review my calendar, flag external meetings, and check for missing rooms or links.
```

Typing "/" and choosing the skill triggers it afterward. Anyone still on the classic side panel saves a shortcut instead.

*Scheduled version.* The evening run is a scheduled task in Claude Desktop holding the core prompt and a line asking Claude to use Claude in Chrome, set to require the computer. Its limit is that the computer must be awake, with Claude Desktop and Chrome open.